Even clearing a value fails through the Claude Tag API when the organization has a restricted compliance configuration such as zero data retention, because no `POST` request is accepted. An organization that uses a customer-managed encryption key (CMEK) meets a narrower limit: the API can turn down some of its requests. Both organizations should ask their Anthropic account team which changes are open to them. The API, in beta for Claude Enterprise organizations only, can signal either situation with status `403` and the code `compliance_configuration_restricted`.